To get a backend that reproduced San Francisco's real demographic distributions, and to verify the model's work along the way, a hackathon team paired Claude with two other agents: a verifier and an adversarial agent. Claude Opus 4.8 wrote all of the project's front end and back end and checked the backend's behavior from end to end. The project was Sim Francisco, a model of the city's population built at the Claude Opus 4.8 Build Day hackathon.